**Page versus reply: where bid comparison content appears**

The supplier-quote-request skill of Claude for Manufacturing presents a bid comparison in two places, a saved internal page and the reply to the buyer. The two divide the content between them.

| Content | Comparison page | Reply |
|---|---|---|
| Recommendation, tradeoff and open requirements | Part 1, with the bid, the reason and every requirement open before an award | Summarized briefly in prose |
| Next step, asked as a question | Part 2 | Included in prose |
| Table per quantity break, with its Readiness column | Part 3 | Left out, because the table is on the page |
| Unsent draft supplier emails | Part 4 | Every draft in full between its delimiters |
| Readiness evidence per prerequisite, figures block and calculations, bid records summary, sources | Part 5, collapsible but never removed | Not part of the short summary |

Draft emails appear in full in both places. The skill's reason for the reply copy is that a draft is something the buyer sends. On the page, each supplier has one expanded card, never tucked into a collapsed section, which lists the supplier, the recipient (or `[recipient: not on file]`), the subject, the whole body and a status of HELD or SENDABLE.

The short summary does not limit follow-up. A question about the bids, such as "walk me through Example Plating at 200", is answered in full in the reply.

A later reply does contain a table. After the buyer decides, the selection record is saved in full and also shown as a short summary table with `decided_by` and `decided_at`. That record covers who decided, when, which bids were on screen and which suppliers had not responded. `decided_at` is the current time with its zone, unless the buyer gave a date the session clock disagrees with. Then the buyer's date is used and the time of day is reported as unknown.